A clinical development lead once received a modelling summary full of Greek letters and nicknames that only its author understood. She wants to know whether a shortened trial forecast is meant to read that way.

The condense_part prompt of the Clinical Trial Forecast skill (Anthropic's repository anthropics/life-sciences) rules it out. The skill builds a Monte Carlo simulation model, and the prompt bars that model's private vocabulary from the text. Three kinds of thing may not appear: parameter ids, symbols (θ, K, W, R), and labels the model gave a component or a scenario.

Claude is told what to write in their place: "say what the thing is and, for a scenario, what it assumes." The rule also holds during compression, where the prompt says never to replace a plain-language name with a parameter id or symbol. Standard trade terms such as estimand or conditional power remain allowed.